**When removing sampling parameters changes nothing (Claude API)**

Claude 4.7 and later models already accept only default sampling values, so their sampling stays as it was when an integration moves to Claude API version `2026-10-21`. The same holds for any request that omitted `temperature`, `top_p` and `top_k` on `2023-06-01`. In both cases the defaults were in effect, a `temperature` of 1.0 among them, and those defaults are what the Messages API uses on `2026-10-21`, where the three parameters are removed.